Kwame maintains an old Node application and has not updated the runtime on his workstation in a long time. After he installs Claude Code, it exits at launch without printing anything. A teammate with a similar machine gets a message instead: "Node version not supported".

Both symptoms point to the same cause. Claude Code requires Node 18 or later, and an older Node version produces either that error or a silent crash on launch. Kwame first checks which version his shell is running:

```bash
node -v
```

If the number is below 18, he installs a current version through nvm:

```bash
nvm install --lts
```

Alternatively, Kwame can install Claude Code with its native installer, which bundles its own runtime and so avoids the Node version issue entirely.